**Building a spreadsheet to choose among Haiku, Sonnet, Opus and Fable. What ordering and what metric?**

Among the newest models in Anthropic's cost measurements, the order from lowest to highest cost and capability is Claude Haiku 5.5, Claude Sonnet 5.5, Claude Opus 5.5, then Claude Fable 5.2, the frontier model.

Make cost per completed task your comparison column, not price per token. Fill it by running your own tasks on each candidate. The same goes for later releases: a newer model can raise or lower your cost per task, so test the upgrade before switching. In Anthropic's internal coding tests, most upgrades cost less per solved task, but that result is directional.